**Our Claude apps gateway sends traffic to Bedrock, and some streams take ages to begin. Can we cap that wait?**

Set `timeouts.upstream_ttfb_ms`. Claude Code 2.1.295 (October 8, 2026) added support for it on the Claude apps gateway's cloud upstreams, meaning the providers the gateway forwards requests to: Bedrock, Vertex, Foundry and others. From that release, a value you set limits how long a stream may take to start on such an upstream. Once the limit passes, the request either fails over or gets a 502. If you already had a value configured, be aware that the release made it take effect on those cloud upstreams, so pick a number that leaves room for normal start times.